**Getting a full Claude Code session moving again**

You have two ways forward once a Claude Code session has outgrown the model's context window and stops with `Prompt is too long`. To continue with earlier turns condensed into a summary, use `/compact`. To begin anew, use `/clear`. Summarizing needs earlier turns, so it cannot help a single exchange, where one prompt and what Claude Code sends with every request take up the space. There the fix is `/clear` followed by a resend with smaller attachments or less pasted text, or fewer tool definitions and memory files. You recognize this situation by the answer `Not enough messages to compact.` from `/compact`.